Why does "What's the weather in San Francisco?" need two Claude API requests when the `get_weather` function lives in the developer's application? Claude cannot see the function's output until the application sends it. The first response therefore contains only Claude's call, as a `tool_use` block. The application looks up the weather and passes it along in a `tool_result` block, and the second response carries the answer. This pattern is the client tool round trip.